**The `caller` field on browser tool use blocks**

`caller` is an optional field of type `BetaToolUseCaller` on the browser tool use blocks of the Claude beta Messages API. A tool use block is the object with `type: "tool_use"` that describes one tool call, such as `BetaBrowserNavigateToolUseBlock` or `BetaBrowserListTabsToolUseBlock`. The field records which party invoked that call. Two parties are possible: the model directly, or a server tool acting on the model's behalf. Because it is optional, a block may appear without it.

```
caller: optional BetaToolUseCaller
```